# Briefing for an engineering manager: scoping a move off Claude Opus 5.6

A Messages API application going from Claude Opus 5.6 to Claude Fable 5.2 has two stages of work.

**Stage one covers what is particular to Claude Opus 5.6.** There are four topics: how thinking blocks fare when a conversation changes model, which fallback models are named, structured outputs schema limits, and prefix checks, the per-request tests for edits to earlier turns. Two of them can be audited from configuration:

- Search for `claude-opus-5-5` used as a fallback model. Each occurrence needs swapping for one of Claude Fable 5.2's permitted fallback targets.
- Count strict tools per request. The ceiling falls from 256 to 20, and it is only one of several lower schema complexity limits on Claude Fable 5.2. Exceeding a limit returns a 400 error.

**Stage two is the Claude Opus 5.5 migration**, performed with `claude-opus-5-6` as the ID being replaced. Most of it transfers, and the two Opus models share prices, rate limits and default effort. Two items deserve a manager's attention.

*Retention can block the launch.* Claude Fable 5.2 requires 30-day data retention. Under a legacy zero data retention (Legacy ZDR) arrangement, it is unavailable without Anthropic's express authorization, and every Claude API request to it returns a 400 `invalid_request_error`. An organization or workspace in that position should enable 30-day retention for a workspace or speak to its Anthropic account team before switching.

*Token prices double.* Input goes from $4 USD to $8 USD per million tokens and output from $20 USD to $40 USD. Prompt cache reads are $0.20 USD per million tokens on both Claude Opus 5.5 and Claude Fable 5.2.